Seconds after launching an agent to compile a wedding seating chart, a planner noticed the wrong guest list and cancelled. The app's logs then showed a review ending, although no review had begun.

Claude Managed Agents (beta) does this by design. While an outcome (a task and rubric sent as `user.define_outcome`) is active, any `user.interrupt` produces a `span.outcome_evaluation_end` event with `result: "interrupted"`, even if the grader hadn't started evaluating. The session is left `idle`, ready for a new outcome or a conversational turn. In the early case, the event's `outcome_evaluation_start_id` is an empty string.

There is one exception. An interrupt sent while the session is paused at its session budget (`budget_reached`) is accepted and ignored, and the outcome stays active. Cancel logic that waits for the `interrupted` result must treat that state separately, because the event will not arrive for such an interrupt.